**Q: I've got the win/loss patterns Claude found in our CRM. How do I turn that into something I can say out loud without sounding like I'm reading a script?**

Ask Claude for talking points as a follow-up in the same conversation. It can take the approaches that worked in comparable wins and convert them into prep for your next call. Specify how many you want, for example 5-6, and say that they should be conversational, worded the way you'd really speak and not as formal scripts:

```
Using the patterns from those similar healthcare deals, give me 5-6
talking points for my next call. Focus on what worked in the wins, and
keep them conversational, not formal scripts.
```